**I'm automating EFS bucket teardown. `status.removal_started` is `true` but the delete hasn't gone through. What retry behavior should I build, and what about 503s?**

In Enterprise Frontier Safeguards (EFS, in beta), this applies to a `draining` External Storage, which is Anthropic's record of a customer-owned Amazon S3 bucket that has been detached from its last workspace. Once `status.removal_started` reads `true`, resend the Admin API delete every few minutes until it succeeds. Success can take about 30 minutes, so allow for that in your timeout.

Have the automation escalate at the one-hour mark: if Anthropic still refuses the delete after an hour, contact your Anthropic account team. A 503 error is a different signal. It means that nothing changed, and you should try the delete again later.